**Q: I always send new work to an old thread in my Claude Code project because I figured reusing it is cheaper. Is that right?**

Not when the thread has been sitting for a while. In Claude Code Projects (public beta), a thread is a session Claude starts for one task. If a thread has been idle longer than the cache lifetime, a follow-up makes it re-read its entire conversation, and that draws on your plan. For new work, ask Claude in the project conversation to start a fresh thread, which can use less than waking the old one. You can compare the effect by opening **Usage** in **Project settings**, where token use is listed per thread.